Claude Mythos models report the Claude API's data-retention-required error as a 404 `not_found_error`, where other models that require 30-day retention return a 400 `invalid_request_error`. The 404 has a second possible meaning, which is that you don't have access to the model. Ask your account team to confirm your access before you turn on data retention.